Sending a campaign, scheduling one, changing subscribers, changing billing and exporting subscriber data are all actions that remain out of reach when Claude is connected to this marketing platform. Visibility is limited too, to whatever the user is already able to view in the platform. These restrictions apply to the Campaign Monitor connector, listed as a plugin in the Claude marketplace.